Omar's guard script reports blocked commands to an internal dashboard, and the dashboard token is pasted near the top of the file. He is about to place the script on a shared server that analysts use through Claude Desktop SSH sessions.

A plugin hook copied into Claude Code managed settings on a remote machine shouldn't carry secrets, because other users of the machine can read both the scripts and the hook definition. Omar takes each secret, including the token, out of both. He stores the token in a file that only the people the hook applies to can read, and has the script read it from there.

That file doesn't hide the token from Claude. Claude runs as those same people, so it can read the file too. Omar should use only a secret that he is willing to give to the analysts and to Claude.